To watch how much output a turn has generated so far in Claude Code's main conversation, look at the text next to the spinner. A line such as `Deciphering… (10m 27s · ↓ 5.5k tokens)` means that 10 minutes 27 seconds have elapsed and the turn has produced about 5.5k tokens of output. The downward arrow shows while tools run or output comes in. This running estimate is the spinner token count, and it is approximate rather than exact.